`clear_thinking_20251015` is enabled from the Python SDK through `client.beta.messages.create`. The call lists the context editing beta in `betas` and adds the strategy to the `edits` list inside `context_management`. It is meant for Claude API conversations that carry thinking blocks from earlier turns. Here `keep` retains thinking for the last 2 assistant turns on `claude-opus-5-6`:

```python
response = client.beta.messages.create(
    model="claude-opus-5-6",
    max_tokens=16000,
    messages=[{"role": "user", "content": "Hello"}],
    betas=["context-management-2025-06-27"],
    context_management={
        "edits": [
            {
                "type": "clear_thinking_20251015",
                "keep": {"type": "thinking_turns", "value": 2},
            }
        ]
    },
)
```